**Client toolset: how the browser use tool splits the work**

The browser use tool on the Claude API (`browser_toolset_20260801`) is a client toolset, meaning that Anthropic defines the tools and your application runs them. Claude emits member tool calls such as `navigate` or `left_click`. Your executor, the code that drives the browser and produces tool results, performs each call and returns the outcome. The exchange repeats until Claude replies with text for the user. Nothing runs on Anthropic's side, and the tool isn't currently available in Claude Managed Agents.